Not every request arrives with a clear plan attached. Some are complex, have multiple threads running through them, and leave it to the model to determine what should happen next. Claude Fable 5 does well when given requests like these. Handling ambiguity of this kind is among the capabilities in which Claude Fable 5 has improved relative to Claude Opus 4.8.